**Q: We're rolling out Claude Desktop in a third-party deployment. Is there any place where I can see who uses it and track what our admins change?**

Yes, the Enterprise Admin Console covers both for Claude Desktop third-party deployments, which the settings menu labels **Desktop 3P**. Its usage analytics feature shows how much each user uses Claude Desktop, measured in sessions, tokens, and estimated cost. The console also lets you keep an audit record of administrator changes.

Usage analytics is off by default, so an Owner or Primary Owner has to turn on reporting before usage appears. An organization that is HIPAA-ready or has customer-managed encryption keys can't turn usage analytics on.